Claude Opus 5.6 (`claude-opus-5-6`) comes with a data retention requirement of 30 days. The exception is an organization that is eligible to use this model with zero data retention, abbreviated ZDR. Two groups are advised to check that they meet the requirement: organizations that use ZDR, and organizations that reach Claude through a cloud platform.